**Lifecycle rules and the two storage constraints in an EFS project**

Lifecycle rules set on the bucket itself remove Sealed Safety Data when a workspace uses Enterprise Frontier Safeguards (EFS, in beta) customer-owned storage on Google Cloud. They delete an object after it is 28 days old, and permanent removal follows at least a day later. The setup also has two requirements among your organization's Cloud Storage policies: `constraints/storage.softDeletePolicySeconds` must allow 0, and `constraints/storage.retentionPolicySeconds` must not apply to the project.